A data engineer at a publishing house has to cut up two kinds of text so that Claude can be given only the relevant parts: reference books with clear headings, and interview transcripts with no headings at all. He wonders whether there is one correct way to do the cutting.

In Retrieval Augmented Generation (RAG), these pieces are called chunks, and there are many ways to produce them. Documents can be chunked by equal portions, by headers and sections, by semantic meaning, or by other strategies. Each approach has tradeoffs that must be evaluated for the specific use case. He might try headers and sections on the reference books, compare equal portions with semantic meaning on the transcripts, and check which version retrieves the context Claude needs for his users' real questions.